Two or three plain-English sentences give an advisor the household's alternative-investments picture and its position against the IPS (investment policy statement) target before any analysis begins. When a platform's data pull came back with nothing, or the target isn't known, those sentences are where Claude states the gap, and they do not describe holdings the brief lacks. This opening passage is called the Executive Summary, and the /alts-brief skill in Anthropic's Claude for Financial Advisors plugin requires it at the top of the brief.